**`operator_service_account_id` on `platform_oauth_app_created`**

`operator_service_account_id` is an optional field on the `platform_oauth_app_created` activity, which the Claude Compliance API returns from `GET /v1/compliance/activities` when an OAuth app is created. It holds the tagged ID of the app's operator service account, meaning the account that the app's back end authenticates as when it calls the Claude API. The field is null or absent in two cases: no operator service account was set at creation time, or the app uses Apple App Attest.